# Estimating memo: one-time and recurring work for self-hosting an agent's sandbox

**To:** engineering lead
**About:** sizing a self-hosted sandbox for our Claude Managed Agents (beta) integration on the Claude API

With a cloud environment we operate nothing, because Anthropic runs the sandbox, the isolated workspace where the agent's commands execute. Self-hosting changes that, and the estimate has three parts.

**Setup items.** We create a `self_hosted` environment, generate an environment key in the Claude Console and run a worker, the program that performs bash and file tool calls on our machines. The self-hosted sandboxes quickstart covers these three. If we later move to Claude Platform on AWS or Claude Models on Google Cloud (Anthropic managed), the key item drops out, since workers there authenticate with platform credentials.

**Operator duties.** Running the worker hosts makes us their operator, and four duties come with the role:

1. Harden the sandbox image.
2. Control network egress from the hosts.
3. Store the environment key and rotate it.
4. Keep sessions isolated from one another.

Each duty needs a named owner. In a cloud environment every session gets a fresh container from Anthropic, so item 4 in particular is work we have never had to plan.

**Replacement work.** Taking on the hosts is only half of the trade. The other half is giving up cloud environment features: preinstalled runtimes and packages, environment variable credentials in vaults, repository skill discovery, and the `file` and `github_repository` session resources. The estimate should include a line for each of these that the agent uses today.